**Our admin hasn't hooked Claude Tag up to any of our tools yet. I assume it's useless in Slack until that's done?**

It's already useful. Even with nothing connected, every Claude Tag session starts from the same baseline:

- It reads its own thread and the channel's history, including pinned items.
- It searches the workspace's content.
- It writes and runs code inside its sandbox, the temporary working environment built for the session.

That baseline is enough for real output. Post a CSV and ask `@Claude` for a chart, or point it at a long thread and ask for a doc, and it can produce either with nothing wired up. Connections set by an admin extend a channel session's reach into your external systems.